**What a single refusal changes in a Fable 5 coding session**

A safety-classifier block inside delegated work does not move an entire Claude Fable 5 session to another model. The worker that was refused switches to Opus, while everything else carries on with Fable 5. Custom multi-agent applications on the Claude API show this per-agent behavior, and it is also how sub-agents behave in Claude Code.